**Worked example: filling one ASM measurement document**

Suppose an instrument export has a row with these values: sample ID "Sample_A", sample name "CHO Cell Culture Day 5", batch "Batch-2024-001", well "A1", absorbance 0.523 AU, ambient temperature 22.5°C and humidity 45%. The Field Classification Guide of the instrument-data-to-allotrope skill, in Anthropic's bio-research plugin, says where each value goes in the Allotrope Simple Model (ASM).

*Finding the container.* An individual measurement is one entry in `measurement-document[]`. That array sits in the `measurement-aggregate-document`, next to `measurement-time` and aggregate-level metadata. Each entry holds a `sample-document`, a `device-control-aggregate-document` and the measurement fields.

*Sample values.* The ID, name, batch and well all identify what was measured and say nothing about how, so they go in `sample-document`. "Sample_A" becomes `sample-identifier`, "CHO Cell Culture Day 5" becomes `written-name`, "Batch-2024-001" becomes `batch-identifier`, and "A1" becomes `location-identifier`. Had the row given a role, it would go in `sample-role-type`, with a value such as "unknown sample role" or "control sample role". A description would go in `description`.

*The reading.* The 0.523 AU figure comes straight from the instrument and wasn't computed from other values in the analysis. It goes in `measurement-document` as `absorbance`. Other direct readings follow the same rule: 12500 RFU maps to `fluorescence`, a Ct value of 24.5 to `cycle-threshold-result`, and 5.67 min to `retention-time`.

*Room conditions.* Environmental conditions that affect measurement quality go in `device-control-document` or in a technique-specific location. The 22.5°C value maps to `ambient-temperature`, and 45% maps to `ambient-relative-humidity`.